GitHub SEO Skill by Devkind is a plugin listed in the Claude marketplace. Devkind made it, and the listing carries the "Anthropic verified" label. The plugin is described as an Agent Skill for GitHub SEO, meaning search engine optimization applied to projects hosted on GitHub. Its name joins that subject, GitHub SEO, with the name of its maker, Devkind.